A failed security control raises two practical questions for a Claude Enterprise organization: what the reason for the control is, and where the setting can be changed. Both answers are shown when a control fails in Security Center, the one-page view of security settings for chat, Cowork, and Claude Code that Owners and members they choose can open.